**My Go service runs under SPIRE. Do I have to run spiffe-helper just to get a token for the Claude API?**

No. With Workload Identity Federation, Go code can fetch its JWT-SVID (the signed JWT carrying the workload's SPIFFE ID) directly from the SPIFFE Workload API. Create a JWT source with go-spiffe, close it on exit, and wrap the fetch in a token provider function that you then hand to the Anthropic Go SDK:

```go
import (
	"context"

	"github.com/spiffe/go-spiffe/v2/svid/jwtsvid"
	"github.com/spiffe/go-spiffe/v2/workloadapi"
)
// ...
	const audience = "https://api.anthropic.com"

	ctx := context.Background()
	source, err := workloadapi.NewJWTSource(ctx)
	if err != nil {
		panic(err)
	}
	defer source.Close()

	fetchJWTSVID := func(ctx context.Context) (string, error) {
		svid, err := source.FetchJWTSVID(ctx, jwtsvid.Params{Audience: audience})
		if err != nil {
			return "", err
		}
		return svid.Marshal(), nil
	}
```

The provider returns the token string produced by `svid.Marshal()`.